The Claude API computer use tool has recommended display resolutions that depend on the kind of work. General desktop tasks suit 1024x768 or 1280x720, while web applications suit 1280x800 or 1366x768. Anything above 1920x1080 is best avoided, to prevent performance issues. An application that does run a higher resolution must make sure that the coordinates Claude returns are accurately scaled to the screen.